Voice mode in Claude, on paid plans, can pull from your connected apps (email, calendar, docs, Slack) without you leaving the spoken conversation. You can ask it to catch you up on today's email, or to brief you from your calendar and CRM before a customer call. Web search also works in voice mode, and it was already possible before access to connected apps was added.